A data engineer is torn between having her tool answer with readable text and having it answer with an object that programs can use directly. The sample handler in the Node/TypeScript guide of Anthropic's mcp-builder skill does both in a single return value:

```typescript
return {
  content: [{ type: "text", text: textContent }],
  structuredContent: output // Modern pattern for structured data
};
```

The `content` array holds the text representation, a block of type `"text"` whose `textContent` was formatted as Markdown or as a JSON string according to the caller's request. The `structuredContent` field holds `output`, the object with the totals, paging values and users, and the guide's comment calls it the modern pattern for structured data. The guide is part of the anthropics/skills repository and applies to projects that already depend on v1 of `@modelcontextprotocol/sdk`.